Evidence of a setup failure survives when you install a Claude Platform MCP tunnel (research preview) with Helm. The setup step runs as a pre-install hook, and a failed run stays in the cluster for inspection. Look in the `mcp-tunnel` namespace for the Job called `mcp-tunnel-setup`, and read what it logged with `kubectl logs job/mcp-tunnel-setup -n mcp-tunnel`. Read the logs first, because you need to remove this Job yourself before retrying: hook resources aren't managed by Helm.